The transport provider under an MCP tunnel on Claude Platform (research preview) has no way to read the payloads of requests or responses, even though the tunnel's WebSocket stream is plaintext. Inside that stream, Anthropic's back end performs an additional TLS handshake with the proxy in your network. The proxy's server certificate is signed by a CA you registered on the tunnel, and the private key is held by you alone. This additional layer is named inner TLS.